**Editor's fact-check of a draft article about Anthropic's client SDKs**

> Draft: "Anthropic has stable SDKs in eight languages."

Adjust. The eight are Python, TypeScript, C#, Go, Java, PHP, Ruby, and Rust, but the Rust SDK is in beta. Please also say what they are: general-purpose clients for the Claude Messages API, and the right starting point for calling it from any of those languages.

> Draft: "You'll need third-party packages for retries and tracing."

Incorrect. Each client SDK includes support for retries, streaming, error handling, and OpenTelemetry tracing. All of them are type-safe and have interfaces idiomatic to their language.

> Draft: "The SDKs only handle messages."

Too narrow. They also cover Claude Managed Agents, the product that runs agents in Anthropic's managed infrastructure.

> Draft: "They wrap the whole Admin API too."

This overshoots in the other direction. Change "the whole" to "most of the", since coverage of the Admin API is not complete.

> Draft: "Any SDK update moves you to the newest API version."

Rewrite. One API version is sent by default per major version of a client SDK. A reader who wants `2026-10-21`, or any newer API version, upgrades to a new major version of the SDK.

> Draft: "OpenAI SDK compatibility is effectively a ninth client SDK."

Remove this line. OpenAI SDK compatibility lets developers reach Claude through the OpenAI SDK surface rather than through the Messages API directly. Anthropic groups it with libraries and integrations, a separate category of tooling whose members are not general-purpose Messages API clients.